# Troubleshooting: a Ruby MCP server breaks after a debug line is added

**Symptom.** A Model Context Protocol (MCP) server written in Ruby communicates over STDIO, meaning standard input and output. It worked until someone added a progress message, and now it is broken.

**Likely cause.** Search the code for `puts` and `print`. Both write to standard output (stdout) by default. In a STDIO-based MCP server, anything written to stdout corrupts the JSON-RPC messages, and the server breaks as a result. The rule for this kind of server has no exceptions: never call either method.

```ruby
# Breaks a STDIO server
puts "Processing request"
```

**Fix.** Send log output somewhere other than stdout. The recommended practice is a logging library that writes to stderr or to files. Ruby's `Logger` pointed at `$stderr` does the job:

```ruby
# Safe in a STDIO server
require "logger"
logger = Logger.new($stderr)
logger.info("Processing request")
```

Replace every `puts` or `print` call with a logger call, then run the server again.

**When this entry does not apply.** The ban is tied to the transport. An HTTP-based MCP server can log to standard output, because that output does not interfere with HTTP responses. If the server in question is HTTP-based, a `puts` line is not what corrupted its responses, and the fault lies elsewhere.

| Transport | Logging to stdout |
|---|---|
| STDIO | Never; it corrupts the JSON-RPC messages |
| HTTP | Fine; HTTP responses are unaffected |